Priya manages bookings for a small wedding photography studio. Someone in an online forum posted a URL that supposedly links Claude to her scheduling software, and she is about to paste it into Claude's settings without knowing who runs it.

That URL points to a remote MCP server, a server hosted on the internet that exposes tools, prompts, and resources Claude can use on her behalf. Claude connects to one through a Custom Connector. Before adding it, Priya should always verify that the server is authentic, and she should connect only to servers from trusted sources. The URL ought to come from the server's developer or administrator, so an anonymous forum post is a reason to stop and check. Once she has confirmed the source, she opens Settings, clicks "Connectors", clicks "Add", selects "Add custom connector", enters the complete https:// URL, and clicks "Add".